Imagine steering a robot first across a thin bridge between two cliffs and then through a hazard-free field. The bridge, like a database migration that must run in exact sequence, allows one safe course and needs precise orders. The field, like a code review where context determines the best approach, allows many successful courses and needs only a heading. With Claude as the robot, these two scenes stand for low freedom and high freedom, the ends of the scale that an Agent Skill author picks from according to a task's fragility and variability.